**The atlasFindings plugin for eSentire Atlas**

atlasFindings is a plugin listed on the Claude marketplace at claude.com/marketplace/plugins/atlasfindings, where an "Add to Claude" link accompanies it. Its tagline reads "Search, investigate, and act on Atlas data". Atlas here means eSentire Atlas, and the listing describes the plugin's purpose in one sentence: "Investigate findings, query assets, and act on tickets across your eSentire Atlas environment."

The plugin provides 19 tools. Their names span eight subjects: tickets, findings, assets, vulnerabilities, missing patches, signal data, organizations and child customers. Two of the activities in the description, acting on tickets and investigating findings, line up with clear clusters of tool names.

Tickets have six tools, more than any other single subject:

- `create_ticket`
- `get_ticket`
- `get_ticket_comments`
- `get_ticket_options`
- `list_tickets`
- `update_ticket`

Findings have three tools, `get_finding`, `list_findings` and `update_finding`. A separate tool, `get_signal_data`, is the only one whose name refers to signal data.

Set side by side, the two clusters share a pattern and differ in one respect. Tickets and findings each have a get tool, a list tool and an update tool, but only tickets have a create tool. Together, the six ticket tools, the three finding tools and `get_signal_data` make up 10 of the 19 tools in atlasFindings.